A product manager at a clinic network, Tomás, is specifying an iPhone app through which patients join video visits. He needs to decide how patients enter a call, what guides them while they wait for the clinician, and how the help desk will work out what went wrong when a visit fails.

The telehealth client app scenario in the Zoom plugin's iOS Meeting SDK skill addresses all three decisions. The plugin is a partner-built Claude plugin for Zoom integrations, kept in Anthropic's knowledge-work-plugins GitHub repository.

In this scenario the user joins as an attendee, with strict permission prompts. For a guided user experience, the app relies on waiting-room and status callbacks, meaning the notifications it receives about the waiting room and status. It also records app-level diagnostic events for support triage. Tomás writes three requirements to match: attendee join, callback-driven guidance, and diagnostic event recording for his support staff.